# Troubleshooting: a retried MCP tool call returns `input_required` again

**Applies to:** Model Context Protocol clients and servers using the ephemeral (no server-side state) tool workflow of SEP-2322, Multi Round-Trip Requests, created 2026-02-03. The proposal is Final and is a historical record; the current specification is authoritative.

**Symptom.** The client answered the server's elicitation request (a request for user input), retried `tools/call`, and received a second result with `"resultType": "input_required"`.

**Explanation.** This can be normal. A user's answer may trigger another requirement. With an Azure DevOps `update_work_item` tool, choosing the Resolution "Duplicate" makes a "Duplicate Of" work item ID mandatory, so the server asks again.

**What the client does.** It collects the new answer and retries under another new JSON-RPC id, echoing any `requestState`. In the bug example the calls use ids 1, 2 and 3 for a single logical request.

**Does the retry need the same server instance?** No. The server keeps no in-memory or persisted state between rounds. Accumulated context travels through the client in `requestState`, and any instance can take any round.

**What the server does last.** On id 3 it decodes `requestState` to recover the earlier resolution and reads the duplicate's ID from `inputResponses`. All required fields are then available, and it performs the update.

**Recognizing the end.** The final result matches the id of the latest retry, reports `"resultType": "complete"`, and includes the `content` array and `"isError": false`:

```json
{
  "jsonrpc": "2.0",
  "id": 3,
  "result": {
    "resultType": "complete",
    "content": [
      {
        "type": "text",
        "text": "Bug #4522 resolved as Duplicate of Bug #4301. State set to Resolved and duplicate link created."
      }
    ],
    "isError": false
  }
}
```